**`code_execution` in a HIPAA 400: what the named feature means**

`code_execution` at the end of the message below is a feature that the Claude API refused because it isn't eligible under HIPAA readiness. A HIPAA-enabled organization receives the error with status `400`:

```json
{
  "type": "error",
  "error": {
    "type": "invalid_request_error",
    "message": "The requested features are not available for HIPAA-configured organizations: code_execution."
  }
}
```

Remove each named feature and retry. A workload that needs those features and doesn't require HIPAA readiness belongs in a separate organization. A later success doesn't prove coverage.